# Code review: a shell helper that reads a Managed Agents agent on Amazon Bedrock

The change under review wraps Get Agent (Amazon Bedrock), a beta endpoint of the Claude API, in a shell function. The submitted code:

```bash
get_agent() {
  curl "https://bedrock.$AWS_REGION.amazonaws.com/anthropic/v1/agents/$AGENT_NAME?version=0" \
      --aws-sigv4 "aws:amz:$AWS_REGION:bedrock" \
      --user "$AWS_ACCESS_KEY_ID:$AWS_SECRET_ACCESS_KEY"
}
```

**The path segment holds the wrong value.** `$AGENT_NAME` holds the agent's name. The path parameter is `agent_id`, a string that is the agent's unique identifier, such as `agent_011CZkYpogX7uDKUyvBTophP`.

**`version=0` is out of range.** The author intended zero to mean "latest". The `version` query parameter is an optional int32 number that must be at least 1 when it is given. Leaving it out is what returns the most recent version.

**The session token is absent.** The regional host and the SigV4 signing (AWS Signature Version 4) for the `bedrock` service match the reference example. That example authenticates with three values, though: the access key ID, the secret access key, and a session token in the `x-amz-security-token` header. Please add the third.

**Suggestion on headers.** `anthropic-version` (a string) and `anthropic-beta` (an array of `AnthropicBeta` values) are listed as optional. The reference example sends both, so I suggest copying its values.

The revised function:

```bash
get_agent() {
  curl "https://bedrock.$AWS_REGION.amazonaws.com/anthropic/v1/agents/$AGENT_ID" \
      -H 'anthropic-version: 2026-10-21' \
      -H 'anthropic-beta: managed-agents-2026-04-01' \
      --aws-sigv4 "aws:amz:$AWS_REGION:bedrock" \
      --user "$AWS_ACCESS_KEY_ID:$AWS_SECRET_ACCESS_KEY" \
      -H "x-amz-security-token: $AWS_SESSION_TOKEN"
}
```